**Handover Letter to the New Maintainer of Our Claude Support Chatbot**

You will be asked three questions in your first month, so here are the answers I would give.

*"Can we move the product text into the system prompt? It looks tidier."* I understand the appeal, since it seems to separate our instructions from the customer's messages. Leave it where it is. Claude works best when most of the prompt content is written inside the first `User` turn. Role prompting, the short text telling Claude who it is in this conversation, is the one exception, and it stays in the system prompt.

*"Replies feel slow. What do we change?"* Lower the effort level, the setting that can be reduced for faster replies, and test. Retrieval-augmented generation (RAG), tool use or long prompts may keep replies too slow even then. At that point try Claude Haiku 5.5, which is fastest at `low` effort, a level suited to chat and short tool tasks.

*"Why doesn't the chatbot resolve every inquiry alone?"* Nobody set that goal. Deflection rate is the percentage of inquiries the chatbot handles successfully without human intervention, and the typical aim is 70–80 percent, depending on how complex the inquiries are. Managers may also request a fixed number for average handle time (AHT), the mean time the chatbot takes to resolve an inquiry. AHT varies widely with the complexity of the issue, so we compare it with our human agents' time and generally aim to come in lower.